**Keeping long tasks safe from workspace recycling**

Files that sit only in the workspace of a Slack thread are lost when Claude Tag recycles that workspace after inactivity. You can prevent the loss by getting work out of it as the task proceeds. Tell Claude to post drafts in the thread along the way, or to commit and push early. Writing "post the file" or "push the branch" into the request itself makes this routine, and the practice is part of the definition-of-done habit.